# Briefing: Authorization Best Practices in the Zoom Plugin for Claude

Anthropic's knowledge-work-plugins GitHub repository includes a partner-built Zoom plugin, a Claude plugin for planning, building and debugging Zoom integrations. One of its reference files, `authorization-patterns.md`, closes with six best practices: validate upfront, fail fast, graceful degradation, audit logging, principle of least privilege, and token caching. They describe how a developer can structure authorization logic in their own backend. They are not Zoom's internal authorization mechanisms.

The practices address a specific situation. An integration often chains several Zoom API calls together, and each step may need different scopes, which are the named permissions attached to an OAuth token, such as `meeting:read` or `recording:read`.

**Before the chain runs.** Validating upfront means checking all permissions before the first call in the chain is made. When a check fails, the backend should fail fast and return a clear error message that states the required scopes.

**When requesting access.** The principle of least privilege means an integration asks for only the scopes it needs.

**While checking tokens.** Token caching means storing token info so the backend avoids making the same validation calls repeatedly.

**When deciding.** Audit logging covers every authorization decision the backend makes.

The remaining practice, graceful degradation, applies when a token has only some of the permissions a chain could use. The same reference points readers to two companion files in the plugin, `authentication.md` and `scopes.md`, and to Zoom's OAuth scopes reference at https://developers.zoom.us/docs/integrations/oauth-scopes/.